Luis maintains a Python newsroom tool in which Claude saves drafts through a tool defined in `save_article_schema`. He has decided that he wants the arguments delivered without the API's pauses between top-level fields, and he has been searching for a request-wide switch to do it.

The feature is fine-grained tool calling in the Claude API, and it is enabled on the tool itself. Luis sets `eager_input_streaming` to `True` in the tool definition:

```python
run_conversation(
    messages,
    tools=[{**save_article_schema, "eager_input_streaming": True}]
)
```

Here `run_conversation` is the application's own helper that sends `messages` and `tools` to the API. The `**` syntax copies the existing tool definition into a new dictionary and adds the key.

The setting disables JSON validation on the API side, so chunks arrive as soon as Claude generates them. It also means that Luis's code must handle invalid JSON in the arguments.